To find the tables that matter most, Claude is instructed to list a warehouse's datasets or schemas, ask "Which 3-5 tables do analysts query most often?" and retrieve schema details for those key tables. Before that it identifies the warehouse, commonly BigQuery, Snowflake, PostgreSQL/Redshift or Databricks, and connects with the `~~data warehouse` query and schema tools, looking at the session's available MCP tools when unclear. These steps form Phase 1, Database Connection & Discovery, of Bootstrap Mode in data-context-extractor, a skill in anthropics/knowledge-work-plugins from Anthropic.